Dozens of brief back-and-forth turns can be captured from the Claude API without a single `thinking` block among them. That leaves a preserved-thinking test, which depends on replaying such blocks to see whether edited history invalidates them, with no material. The gap need not come from a bug in the capture. A model may simply answer a short turn directly, as Claude Fable 5.1 frequently does when left at its default effort, and that is permitted behavior under adaptive thinking.